`/usage`, a Claude Code command, was improved in version 2.1.305. Each warning it shows is now a one-line fix that names its source, and pressing `f` applies the fixes. These fixes are not limited to that one command: the same ones appear in VS Code and in `/doctor`.